The Canva connector is listed in the Claude marketplace on claude.com, where its one-line description reads "Search, create, autofill, and export Canva designs". Those four actions are carried out from Claude: a user can look for existing Canva designs, make new ones, autofill them and export them. The listing page offers an "Add to Claude" button for adding the connector.